A tool that refuses its key at launch, with no request sent yet, is a recognizable failure in Claude Managed Agents sandboxes. The timing points to the cause: the client is checking the key's format locally, perhaps looking for an `sk-` prefix, and the value it sees is an opaque placeholder. The real secret isn't present in the sandbox to pass that check, because `environment_variable` vault credentials are substituted only at egress, as the request goes out.